**Letting a department head run their own numbers**

Every month, the head of customer support at a software company asks Tomasz, the Claude Enterprise Owner, how her team uses Claude. Tomasz runs the numbers and forwards them. He would like her to serve herself, but making her an admin goes too far.

Delegated access to smart reports solves this. Smart reports show how an organization uses Claude, and delegation lets team leads or department heads run them without being made admins. Tomasz opens **Analytics > Smart reports**, clicks **Manage access**, adds her, and assigns her scope. She must be on the **Custom roles** access level.

As a delegate, she can report only on the groups, departments, or cost centers that Tomasz chooses, and she never gets a whole-organization option. She sees only the reports she ran and those that others share with her.